A Claude API fallback attempt can run with thinking `disabled` even though its `fallbacks` entry never asked for that. Under the `server-side-fallback-2026-07-01` beta header, this outcome follows when the entry omits `thinking` and its substitute `model` supports `disabled` but not the thinking `type` set on the `/v1/messages` request. The rule is specific to one request type, `between_tools`.